**Worked example: three findings exported to FHIR with clinical-note-extract**

Suppose a user runs the clinical-note-extract skill from Anthropic's anthropics/healthcare repository on one note and asks for FHIR output. The note contains these lines:

> Patient denies chest pain. Possible pneumonia. Mother had diabetes.

For each finding, the extraction worker returns a `value`, a `span` (the verbatim text it read), a `location`, and assertion axes such as `presence` and `experiencer` (whose finding it is). A validation pass then checks the spans and looks up terminology codes before the export begins.

*Chest pain.* The note denies it, so the record says `presence: absent`. In the exported `Condition`, `verificationStatus` is `refuted`.

*Pneumonia.* The wording is uncertain, which gives `presence: possible` and a `verificationStatus` of `unconfirmed`. Had the note stated the diagnosis outright, `present` would have become `confirmed`.

*Diabetes.* Here the experiencer is the mother. Any record where `experiencer != patient` is written to `FamilyMemberHistory.condition`, and no `Condition` resource is created for it.

For the two patient findings, `Condition.code` is built as a `CodeableConcept` that joins the extracted `value` with the outcome of the terminology check:

```
{text: value, coding: [{system, code, display}]}
```

The `text` element holds the extracted `value`, and the `coding` entry holds the system, code and display name.

Provenance survives the conversion as well. The `span` "denies chest pain", together with its `location`, is placed in `Condition.note` or in a provenance extension, so a reader of the FHIR resource can trace it to the words in the note.